**Activate, then attach: the Admin API sequence for an S3 bucket**

Activate and attach are the two Admin API requests that put a registered, customer-owned Amazon S3 bucket to work under Enterprise Frontier Safeguards (EFS, beta). Activate has no body. Anthropic examines the bucket, its KMS key, and the roles for Sealed Safety Data, and the status turns `available` when every check passes. Attach comes second and is sent for each workspace that should use the bucket. A successful attach moves the status to `active`, although that status alone doesn't show that the attach has taken effect.